**How Code Review usage is billed**

Code Review for Claude Code, the GitHub pull request reviewer for Team and Enterprise plans, is billed separately through usage credits. It doesn't count against the usage included in the plan. The charges appear on the organization's Anthropic bill, and this holds regardless of whether the organization uses AWS Bedrock or Google Vertex AI for other Claude Code features.